Enterprise Frontier Safeguards (EFS) lets a platform's customer hold their own storage bucket for safety data. A platform here is a business that sends its customers' traffic to Claude. The customer's bucket can be in Amazon S3 or in Google Cloud Storage. Holding a key is a separate choice: the customer can have a key of their own, but EFS does not require one for a customer-held bucket.